**Output tokens as a latency lever on the Claude API**

Output tokens are the tokens a Claude model writes in a response, and thinking tokens count among them. The model produces them one at a time, in sequence, so the time a request takes to finish grows with their number. Each token the model skips, whether in its thinking or in its visible reply, shortens the wait. Reducing output tokens is therefore a direct way to lower latency on the Claude API.